**The `rbac_roles` path and its parent connector paths**

`GET /v1/organizations/connectors/{connector_id}/rbac_roles` reports what each custom role allows on a single connector. It sits beneath `GET /v1/organizations/connectors/{connector_id}` and `GET /v1/organizations/connectors`, which return the organization's connectors, those added by Anthropic included. Every connector shows whether it's on, which tools it restricts and who added it. All three belong to the Admin API's Connectors API, in beta for Claude Enterprise, unavailable with HIPAA readiness enabled, and dependent on the `anthropic-beta: ce-connectors-2026-09-16` header.